A `tool_result` block carries Wolfram Alpha's output back to Claude in the Claude Cookbook Wolfram Alpha recipe (Anthropic Python SDK, April 3, 2024). It goes in a second `client.messages.create` call with `max_tokens=2000` and the same `tools`. That call holds three messages: the original prompt, Claude's first reply as the assistant turn, and a user turn with the block, whose `tool_use_id` is `tool_use.id`.

```python
response = client.messages.create(
    model=MODEL_NAME,
    max_tokens=2000,
    tools=tools,
    messages=[
        {"role": "user", "content": prompt},
        {"role": "assistant", "content": message.content},
        {
            "role": "user",
            "content": [
                {
                    "type": "tool_result",
                    "tool_use_id": tool_use.id,
                    "content": str(tool_result),
                }
            ],
        },
    ],
)
```